The advisor strategy, as Anthropic describes it, allows faster, lower-cost worker models to call more intelligent models to check their plan and evaluate their work. The worker, also called the executor model, is coached only when needed. In its July 24, 2026 article on choosing Claude models, Anthropic reported an example on the SWE-bench Pro benchmark: Sonnet 5 with a Fable 5 advisor was within 10% of Fable 5's score at 63% of the price of using Fable 5 for the whole task.